**Writing assertions that measure something**

In the skill-creator skill, which Anthropic publishes in its claude-plugins-official GitHub repository, an assertion is a check that is evaluated against the outputs of a test run and marked as passing or failing. Claude drafts assertions for each test case during the period when the test runs are executing, then walks the user through them. If `evals/evals.json` contains assertions already, the task becomes reviewing them and explaining what each one checks.

The skill gives two marks of a good assertion. It should be objectively verifiable, and it should have a descriptive name, one that reads clearly enough in the benchmark viewer for a person glancing at the results to understand immediately what is being checked. Some skills do not suit this treatment. Subjective ones, such as skills for writing style or design quality, are better evaluated qualitatively, and the skill warns against forcing assertions onto things that need human judgment.

For an assertion that can be checked programmatically, the advice is to write and run a script instead of eyeballing the output. Three reasons are given: scripts are faster, they are more reliable, and they can be reused across iterations.

Assertions come under scrutiny again after the results are aggregated. In the analyst pass, Claude reads the benchmark data for patterns that the aggregate stats might hide. One is the non-discriminating assertion, which always passes regardless of the skill. The pass also looks for high-variance evals, which are possibly flaky, and for time/token tradeoffs. The "Analyzing Benchmark Results" section of `agents/analyzer.md` describes what to look for.